**I restarted my self-hosted Managed Agents server and my agents and sessions were gone. What happened?**

The likely cause is that the server had no database. In self-hosted Claude Managed Agents, `cma-server` holds its data in memory when it runs without one, and a restart wipes that data. Since the server is what stores agents, sessions and each session's history, all of those disappear together.

To keep data across restarts, give the server a database. The supported one is PostgreSQL, version 16 or later. Check the version if you plan to use an existing PostgreSQL installation, because 16 is the minimum.